# Troubleshooting: a conversation stalls after a `wait` call

**Applies to:** the wait tool (`type: "wait_20261101"`, `name: "wait"`) in the Claude beta Messages API, which the model uses while a tool call is still running.

**Symptom.** The model called `wait`, `max_wait_seconds` was set to 300, and ten minutes later nothing has happened.

**Cause.** The application expected the API to run the clock. It does not: the API neither waits nor enforces `max_wait_seconds`. That optional parameter states the longest a single wait may last, and the model is told the figure, but ending the wait is the job of your code.

**Fix.** Start a timer when a response contains a `wait` call. Send the next request when a result becomes ready, when your `max_wait_seconds` runs out, or when any `timeout_seconds` found in the input of the `wait` call has elapsed.

```json
{"type": "wait_20261101", "name": "wait", "max_wait_seconds": 300}
```

**Related checks**

- *Is the limit in range?* `max_wait_seconds` accepts 1 through 86400 seconds.
- *Does the `wait` call get its own answer?* The follow-up request must include a `tool_result` for the `wait` call, separate from any finished work.
- *Are finished results addressed correctly?* Each ready result travels as a `tool_result` whose `tool_use_id` matches the call that produced it. If two jobs finished during one wait, send a result for each under its own ID, along with the answer to `wait`.
- *Did the timer expire with nothing ready?* The next request still goes out, and it still answers the `wait` call.